Dmitri is prototyping a shift-handover assistant for a bakery with the Claude API. Staff ask it about today's date and the time, and he wants the smallest piece of Python that lets Claude fetch them.

He needs a tool function, a plain Python function executed when Claude decides it needs extra information. This one relies on `datetime` from Python's datetime module and includes input validation:

```python
def get_current_datetime(date_format="%Y-%m-%d %H:%M:%S"):
    if not date_format:
        raise ValueError("date_format cannot be empty")
    return datetime.now().strftime(date_format)
```

The function reads the current time with `datetime.now()` and formats it according to the provided format string. An empty format raises a `ValueError` with a clear message. Dmitri still has to write a JSON schema that describes the function to Claude and integrate it into his chat system.